**Q: How do I know that the second container actually logged in with the new connect token before I kill the first? Docker Compose, Claude Enterprise MCP tunnel.**

Look for `relay authenticated` in the new tunnel client's log. With `OLD` and `NEW` holding the two container IDs in the same shell, this command stops and removes the old client only if the new one has authenticated:

```bash
sleep 5; docker logs "${NEW:?}" 2>&1 | grep "at capacity" ||
  { docker logs "$NEW" 2>&1 | grep "relay authenticated" && docker stop "$OLD" && docker rm "$OLD"; }
```

If it prints `relay authenticated`, continue. Empty output earns one retry. After a second empty result, or `at capacity`, remove the second tunnel client: read the cause with `docker logs "$NEW"`, then run `docker rm -f "$NEW"`.